**Q: Newer models usually write more, don't they? The same drafting prompt gives me shorter output on Claude Opus 5.6 than on Claude Opus 5.5. Did I break something?**

Shorter output is expected: Claude Opus 5.6 writes more concisely than Claude Opus 5.5. Only in rare cases does that become too terse, for detail-heavy work such as a legal review. If points you need are missing, add this to your system prompt:

```text
Do not set yourself a word, page or item target. Keep each point tight, but never shorten the work by leaving points out: the reader uses it as the full record and will not re-read the sources, so anything omitted is lost to them. Keep any summary short and let the body run as long as the material needs.
```

Don't make it a default, because responses become longer and more expensive with it. If the shorter output already covers what you need, leave your prompt alone.